**Reference card: content block types around code execution in the Claude API**

When Claude runs code server-side, its reply is a sequence of interleaved blocks, with prose and tool results mixed together. The table lists what each block type holds.

| Block type | Contents |
| --- | --- |
| `text` | Claude's explanation |
| `server_tool_use` | What Claude is doing |
| `bash_code_execution_tool_result` | Output of code execution, with `return_code` indicating success or failure |
| `text_editor_code_execution_tool_result` | Results of file operations |
| `code_execution_tool_result` | Output of code execution, possible when another tool in the request names code execution among its `allowed_callers` |

Three points help when writing a parser for these blocks.

First, the first two rows answer different questions. A chat window that shows Claude's words reads `text`, while an activity log that shows Claude's actions reads `server_tool_use`.

Second, the presence of a `bash_code_execution_tool_result` does not establish that the code worked. Inspect `return_code` before treating the output as a success.

Third, the last row can apply to requests built around web search. `web_search_20260209` and later versions list code execution in `allowed_callers` by default, so an application that uses one of them should be ready for a `code_execution_tool_result`. That block may contain an `encrypted_code_execution_result`, which has a field named `encrypted_stdout` in place of `stdout`. A parser that expects `stdout` in every execution result will not find it there.